Support staff, data scientists and engineers rarely need identical access to the Claude API, and each group's spending may need its own line. One workspace per group addresses both needs: limited access for support's customer tools, dedicated API keys for data science, developer access for engineering. Be aware that the workspace roles and API keys behind this setup behave differently on Claude Models on Google Cloud (Anthropic managed) and Claude Platform on AWS. The pattern is called team or department isolation.